**The AI Lawyer plugin for Claude**

AI Lawyer is a plugin listed on the Claude marketplace at claude.com/marketplace/plugins/ai-lawyer. Its listing names four areas of work: legal research, contract analysis, agreement drafting and workspace management.

The plugin has two kinds of parts. One is a connector, also named AI Lawyer, which connects to mcp.ailawyer.pro. The others are skills, each of which covers one type of task and comes with a description of when it should be used. Five skills are included:

1. case-organization
2. contract-review
3. document-drafting
4. get-started
5. legal-research

Four of these names line up with the four areas of work. Legal research corresponds to legal-research, contract analysis to contract-review, agreement drafting to document-drafting, and workspace management to case-organization. The fifth, get-started, concerns setup.

The listing also states what the plugin can do with a user's material. It can read, create, update and permanently delete three kinds of items: documents, conversations and cases. Two words in that statement set its scope. The items are described as "authorized," so the operations are claimed for authorized documents, conversations and cases. Deletion is described as permanent, which means that the plugin's abilities go beyond reading and adding and include removing items for good. For agreements, the listing adds a further set of three actions, which are to draft, revise and export them.